Requests stop succeeding at once, on each Claude Enterprise MCP tunnel install that still relies on it, when a particular credential is revoked: the certificate authority, or CA. Service returns only after an Owner re-adds that CA or the CA is replaced. When you tidy up after correcting a tunnel's domain or ID, that risk decides where a revocation may happen. Leave the correct tunnel's CA untouched, and have a CA revoked only on the wrong tunnel, and only if none of that tunnel's installs still uses it.